Priyanka teaches an evening programming class and likes to show students what Claude Code's tools return. In an older recording, a second look at the same file gave back only a short note that read "file unchanged since your last Read". In her live demo that note never appears, and a student asks why.

The note was a stub, a placeholder returned by the Read tool in place of the file's text. Claude Code 2.1.317 removed it. Reading an unchanged file again now returns its content.

So Priyanka's recording shows an earlier version, and her demo shows the behavior of 2.1.317: a repeat Read of a file gives the file's content even when nothing in it has changed since the last Read.